*Our nightly job calls `drop_block_probe.py captures/ --count-tokens --mode error`, but the log shows only a plan and no results. Counting tokens is free, so why would it hold back?*

The command is missing `--yes`. This script, which replays captured Claude API requests to detect broken thinking blocks on preserved-thinking models such as Claude Sonnet 5.5, sends nothing without that flag, and the free token-counting pass is no exception. A bare invocation prints the plan and stops.

```text
python3 shared/preserved-thinking-migration/drop_block_probe.py captures/ --yes --count-tokens --mode error
```

With `--yes` added, the requests go to `/v1/messages/count_tokens` and 400 responses mark the breaks. Be deliberate about adding the flag to runs without `--count-tokens`, because those replay against `/v1/messages`, where each request is billed.